`Ctrl+U` and `Ctrl+L` both changed behavior in Claude Code 2.1.111. `Ctrl+U` had previously deleted to the start of the line, and from that release it clears the entire input buffer, with `Ctrl+Y` restoring the cleared text. `Ctrl+L` continued to clear the prompt input and gained a second effect, which is forcing a full screen redraw.